**How to set up a JavaScript project for an MCP server for Claude**

These steps prepare the project used in Anthropic's quickstart "Build your first MCP server for Claude". An MCP server is a program that gives Claude callable tools.

First confirm that you have the following:

- Node.js 18 or later. Run `node --version` to check; the steps were verified on Node.js 22.
- npm, which ships with Node.js.
- Claude Code, Anthropic's command-line coding tool, installed and signed in. The `claude -p` command can only send a prompt from a signed-in account.
- Two terminal windows, because the server occupies one while you type commands in the other.

1. Create the folder and move into it. All later commands run from here.

```bash
mkdir mcp-quickstart
cd mcp-quickstart
```

2. Generate a default `package.json`, then mark the project so that Node.js treats its files as ES modules.

```bash
npm init -y
npm pkg set type=module
```

3. Install the two dependencies: the MCP TypeScript SDK, which works from plain JavaScript too, and `zod`, which the SDK uses to describe tool inputs.

```bash
npm install @modelcontextprotocol/sdk zod
```

4. Run `npm ls --depth=0` to see what arrived. The quickstart was verified with `@modelcontextprotocol/sdk@1.30.1` and `zod@4.6.5`.

You do not add a web framework as a separate install. Express is already a dependency of the SDK, which hands you a prepared app that includes JSON parsing and localhost protection:

```js
import { createMcpExpressApp } from '@modelcontextprotocol/sdk/server/express.js';

const app = createMcpExpressApp();
```